**Which URL updates a telemetry destination on Claude Platform on AWS?**

To rename, disable or otherwise change an OpenTelemetry export destination on Claude Platform on AWS, the POST request goes to a regional host, not to `api.anthropic.com`. Two values fill in the address: the AWS region, which sits inside the hostname, and the destination ID, which starts with `tdst_`. The path matches the one that the direct Claude API uses for this beta operation. Put together, the address is:

```
https://aws-external-anthropic.$AWS_REGION.api.aws/v1/organizations/telemetry_destinations/$DESTINATION_ID
```